**Reject or drop: handling thinking blocks after a history edit**

When an application changes `system`, `tools`, or an earlier message and then replays a Claude Fable 5.1 thinking block, that block fails the API's check that the content before it is unchanged. A developer can pick the outcome, rejection or dropping the block, by setting `prefix_mismatch_behavior`. Any dropped blocks are then listed in the response's `input_transformations` field. The September 1, 2026 release offered both controls in beta, enabled by sending the `thinking-binding-controls-2026-08-01` header.